An analyst at a grocery cooperative keeps his supply chain models in an online platform, and the workspace has become cluttered. He wants to know whether connecting it to Claude covers housekeeping such as moving, sharing and deleting items, or setting up a new database.

The Optilogic integration for Claude lists tools for this in the Claude Marketplace. Eight are file and folder tools:

```
list_files
read_file
copy_file
move_file
delete_file
share_file
delete_folder
share_folder
```

Four are database tools:

```
create_database
list_databases
list_database_templates
rename_database
```

Moving, sharing, deleting and database creation all appear among these names. Both files and folders have a delete tool and a share tool. The analyst needs a free or paid Optilogic account, and he is redirected to Optilogic to sign in and authorize access before using the integration.